What does an AI security server receive when Claude wants to look up accounts renewing in Q4 through a tool on an MCP server? With Inference hooks, which require a Claude Enterprise organization, it gets the query, the tool's name, and the server's confirmed address:

```json
{"type": "tool_use", "id": "toolu_01GhIjKlMnOpQrStUvWxYzAb", "tool_name": "crm_search", "input": {"query": "accounts renewing in Q4"}, "tool_info": {"type": "third_party", "toolset_name": "crm", "origin": "https://mcp.crm.example.com", "verified_origin": true}}
```

`verified_origin` being `true` shows that Anthropic connects to `https://mcp.crm.example.com` itself. The structure is a `tool_use` block from a tool call frame.